# Worked example: a background Claude Code agent in its own worktree

Priya wants a Claude Code agent to update test fixtures while she keeps working in her main checkout. She has two requirements: the agent should not occupy her foreground session, and it should work in a directory other than hers.

**Running in the background.** Version 2.1.49 (February 19, 2026) let agent definitions include `background: true`, which makes the agent always run as a background task.

**Working in isolation.** A git worktree is a second working directory for the same repository. Subagents gained `isolation: "worktree"` in 2.1.49, for working in a temporary git worktree. Version 2.1.50 (February 20, 2026) added the declarative form for agent definitions. Priya puts both lines in her agent's definition:

```yaml
background: true
isolation: worktree
```

**Checking the setup.** She uses the CLI command that 2.1.50 added to list all configured agents and looks for hers in the output:

```bash
claude agents
```

**Stopping the work.** Partway through, Priya realizes she gave the wrong instructions. Version 2.1.49 added a Ctrl+F keybinding to kill background agents, with a two-press confirmation, so she presses Ctrl+F and then presses it again.

**An alternative she skipped.** Had Priya wanted her entire session isolated, with no separate agent, she could have started Claude with `claude --worktree` or `claude -w`. That flag, also from 2.1.49, starts Claude in an isolated git worktree. Her chosen setup needs 2.1.50 or later, because the definition field and the listing command both arrived in that release.